# Bug report: wait holds in a Claude async tool loop run long and break history

**Context.** A Python service calls the Claude Messages API with async tools and declares the wait tool as `{"type": "wait_20261101", "name": "wait", "max_wait_seconds": MAX_WAIT_SECONDS}`, where `MAX_WAIT_SECONDS = 600`. *Holding* a wait call means leaving it unanswered while background work runs. `take_finished(seconds)` blocks until a running call completes or the time passes.

**Faulty code.**

```python
messages.append({"role": "assistant", "content": response.content})
if any(call.name == "wait" for call in calls):
    late_results = take_finished(MAX_WAIT_SECONDS)
```

**Symptom 1.** A wait call with `timeout_seconds` of 45 was held far longer than 45 seconds, because the code ignores the input. Anthropic's tutorial loop takes the smaller of `MAX_WAIT_SECONDS` and each integer `timeout_seconds`, which gives 45 here. It also tests with `all`, so the limit is 0 unless the response consists purely of `wait` calls.

**Symptom 2.** After an exception in the hold, the saved history ended with a `wait` call that had no result. The response had been appended too early. It belongs in `messages` only once all of its calls have results.

**Fix.**

```python
limit = 0
if all(call.name == "wait" for call in calls):
    limit = MAX_WAIT_SECONDS
    for call in calls:
        timeout = call.input.get("timeout_seconds")
        if isinstance(timeout, int):
            limit = min(limit, timeout)

late_results = take_finished(limit)
# Build a result for every call, then store the response and the results.
```

**Expected behavior.** For a wait-only response with a call running, the hold lasts until that work finishes or the limit passes. One message then carries the wait answer and the late results, which are the final results of finished background calls. With no call running, the wait call is answered immediately.